Marek has just finished a login form for a community library's website. Before he commits it, he would like someone to look for security mistakes and explain them, but his only colleague is on holiday.

The `/security-review` command in Claude Code runs a security analysis before code is committed. Marek first opens a Claude Code session in his project. He can do that in the "Code" tab of Claude Desktop, or in the terminal from the project directory:

```
claude
```

Inside the session he runs:

```
/security-review
```

Claude analyzes the codebase and identifies potential security concerns. Every issue it finds comes with a detailed explanation, which Marek then reads through. The check complements manual code review and does not replace it, so his colleague should still look at the form after returning.